**`search_files`, `read_file` and `record_finding`**

`search_files`, `read_file` and `record_finding` are the three base custom tools of the research agent in the Claude Cookbook context engineering example (March 20, 2026), written in Python for the Claude API. `search_files` looks for a keyword in document filenames and contents and returns the matching paths with a short excerpt. `read_file` returns the full content of a document given its path. `record_finding` stores a freeform finding for the current session only. The loop that drives this agent can be run with a context-management configuration, such as compaction or tool-result clearing, or with none at all.